**How to create an AWS KMS key for Claude CMEK in the AWS console**

These steps produce the key for customer-managed encryption keys (CMEK) on Claude Platform or Claude Enterprise. Have the CMEK key policy ready in a text editor first: the JSON document that gives your AWS account admin control and gives Anthropic's IAM role access to the key.

1. Open the AWS KMS console and switch to the region where the key will live. Every AWS commercial region works, and `us-east-2` has the lowest latency.
2. Go to **Customer managed keys** and click **Create key**.
3. On the configuration step, confirm four settings. **Key type** is Symmetric and **Key usage** is Encrypt and decrypt. Under **Advanced options**, **Key material origin** is KMS and **Regionality** is Single-Region key.
4. Give the key an **Alias**, for example `anthropic-cmek`.
5. Leave the key administrators list unselected. The key policy already hands your AWS account full admin control.
6. Select no key users, and enter nothing under **Other AWS accounts**. The policy covers the access that is needed.
7. At **Edit key policy**, click **Edit** and overwrite the entire policy with the CMEK key policy.
8. Review the settings and click **Finish**.
9. Open the new key under **Customer managed keys** and copy its ARN, the identifier AWS assigns to the key.

Pass that ARN to the person who will add the key in Claude. On Claude Platform, that person pastes it into the **KMS key ARN** field in the Claude Console.